Check 7 of the code-modernization plugin's modernize-preflight command searches each `permissions.deny` list in Claude Code settings for an `Edit` rule covering everything under `legacy/`, the folder that holds the legacy code. It accepts these forms, or any broader `Edit` deny:

```
Edit(legacy/**)
Edit(./legacy/**)
Edit(**/legacy/**)
Edit(/legacy/**)
Edit(//…/legacy/**)
```

`Edit(/legacy/**)` counts only in project files, because in user settings a leading `/` anchors at `~/.claude`. The last form is an absolute path. A `Write(...)` rule does not count, since file writes are matched through `Edit`.